Asking for at least three tags, or for a price in steps of five, breaks a Claude structured outputs schema. Each fragment below brings a 400 error:

```json
{ "type": "array", "items": { "type": "string" }, "minItems": 3 }
```

```json
{ "type": "integer", "multipleOf": 5 }
```

The second is a numerical constraint, a group that also includes `minimum` and `maximum`. The first exceeds the only array constraint allowed, `minItems` set to 0 or 1. When a schema has such unsupported constraints, most SDK helpers are able to transform it. Certain rules vary on Claude 5.5 and earlier models.